A 400 error comes back when a single call carries both `managed-agents-2026-04-01` and `agent-memory-2026-07-22` as beta values. The first is the normal value of the `anthropic-beta` header, and the SDK adds it without any action from the developer. The second replaces it on the `/v1/memory_stores…` endpoints, according to the docs. These header rules belong to Claude Managed Agents, a beta that every Anthropic API account has enabled by default.